**Q: Show me what a folder-per-agent repo looks like for `ant apply`.**

Anthropic's `ant apply` accepts one directory per Claude Managed Agents agent, at `agents/<agent-name>/`:

```
agents/summarizer/agent.md
agents/summarizer/environment.yaml
agents/summarizer/vault.yaml
agents/summarizer/deployment-nightly.yaml
```

The agent, environment and deployment files are recognized because their names are or start with the resource kind. A file named for its kind alone, like `agent.md` or `environment.yaml`, takes the directory's name, `summarizer` in this example. Deployments follow the pattern `deployment-<name>.yaml`. Remember to put `type: vault` inside `vault.yaml`: a filename never makes a vault, and this file sits outside `vaults/`.